On a game studio's Windows build machine, technical artist Keiko tries to set up Claude Code from a note that a teammate left. The terminal answers `The token '&&' is not a valid statement separator`, and she starts thinking about splitting the line into three pieces and running them by hand.

There is a simpler explanation and a simpler fix. That error means she is in PowerShell but ran the command meant for CMD, the Command Prompt, which chains its steps with `&&`:

```batch
curl -fsSL https://claude.ai/install.cmd -o install.cmd && install.cmd && del install.cmd
```

Claude Code has its own installer for PowerShell, and that is the one to run in the window she already has open:

```powershell
irm https://claude.ai/install.ps1 | iex
```

She can then open a new terminal and confirm the result with `claude --version`.